To find out which portfolio companies are behind plan this quarter, or what their beta-adjusted net in European cyclicals is, deal partners and portfolio managers can put the question in ordinary English. The answer uses context from the firm's own position, portfolio and risk systems, reached through connectors within a project scoped to that team. Anthropic's guide "The AI Investment Firm" describes this question-answering use case as taking place in Claude Enterprise.